**Run history and Show more (Claude Code Desktop scheduled tasks)**

The **History** list on a local scheduled task's detail page in Claude Code Desktop records every past run of that task. Skipped runs are part of the record, so the list is not limited to runs that took place. **Show more** loads older entries. To see the list, go to the **Code** tab, click **Scheduled** in the sidebar (**Routines** under the earlier name), and pick the task.